Which contract was it? Daniel, who manages document templates for a property company, sees that the Word add-in made a run of edits on Tuesday and wants to review the file. He has been searching prompt text for hints such as tenant names.

The trace data already names the file. His company uses Office agents through Amazon Bedrock, a direct provider deployment (Google Vertex AI and gateways are the others), with a custom OpenTelemetry collector receiving spans, the timed records of each user turn. The `document.url` attribute identifies the file being worked on. Custom collectors receive all span attributes without redaction or filtering, document URLs included.

Daniel filters by `session.id` to isolate the add-in session, then reads `document.url`. That gives him the file but not the person: spans in this mode have no `user.email`, so the user comes from identity provider logs.